# Worked trace: four plugin updates to one Claude Tag Bundle

This trace follows Update Bundle Plugins in the Claude Tag API (beta, Claude Enterprise organizations only). Letters stand in for real plugin IDs, and the Bundle begins with `A`, `B`, `C`.

**Request 1**

```json
{"plugin_ids": ["C", "E", "A", "D", "B", "E"]}
```

The stored list becomes `A`, `B`, `C`, `E`, `D`. Reordering isn't possible, so the three kept plugins stay where they were. The additions follow in the order sent, and the duplicate `E` is ignored. Sessions that start now use all five, but a session already running picks up neither addition.

**Request 2**

```json
{"plugin_ids": ["A", "B", "C", "E", "D", "F", "G"]}
```

Suppose `G` fails the conditions for adding plugins. The response is `400` with `plugin_not_available`, and `F` isn't saved either, because one refusal means nothing is stored. Only `F` and `G` were checked, since the Bundle already held the rest. An organization with restricted changes might be unable to add any plugin.

**Between requests**

A colleague connects a credential, and for this service claude.ai adds Anthropic's plugin, `H`. A manual edit in claude.ai could also alter the list, even in read-only mode.

**Request 3**

```json
{"plugin_ids": ["A", "B", "C", "E", "D", "F"]}
```

`F` is added and `H` disappears, because every omitted plugin is removed. Removed plugins can't always be added back, and a running session might keep `H` anyway. Reading the current list first and merging in `H` would have avoided the loss.

**Request 4**

```json
{}
```

Nothing changes, since the field is left out. An empty list or `null` would have cleared all plugins, and any field other than `plugin_ids` would have returned `400`.